A hobbyist who runs a birdwatching site has an agent summarize sightings each evening. He assumed each conversation vanished when the job ended, and he is surprised to find last month's transcripts still there.

His job is a scheduled deployment in Claude Managed Agents (beta, header `managed-agents-2026-04-01`), and each successful run starts a session. Sessions are stateful resources, and their transcripts persist until he deletes them. If he wants old ones gone, deleting them is up to him.

Claude Managed Agents, scheduled deployments included, is accordingly not eligible for zero data retention (ZDR). The single exception is self-hosted Managed Agents under Legacy ZDR. Managed Agents is also not eligible for HIPAA, and that holds for all of its sub-features. The endpoints these data-handling terms apply to are `/v1/agents`, `/v1/sessions` and `/v1/environments`.